Catching nuanced obligations and departures from standard terms in agreements, then clearly explaining why they matter, was where Claude proved more consistent in one company's model testing, according to that company's CEO, Cecilia Ziniti. Contract analysis and clause interpretation showed the largest differences in those evaluations. The company is GC AI, which runs Claude Sonnet for customer-facing legal workflows and Claude Opus for more complex reasoning.